A developer who writes raw HTTP requests to manage Claude's Slack settings must attach a beta header to every one of them, while someone using the SDK or the `ant` CLI gets that header sent for them. This applies to the Claude Tag API, a beta for Claude Enterprise organizations that controls Claude Tag, Claude's Slack teammate feature. The value that the header needs is `experimental-claude-tag-2026-10-21`.